**Short question, Python SDK:** how to switch off only search and fetch in Claude Managed Agents without dropping the rest of the built-in tools?

Leave the toolset enabled by default and override those two tools by name. On the `agent_toolset_20260401` entry, which is the built-in toolset, `default_config` turns the tools on with an `auto` permission policy. The `configs` list then carries per-tool settings, where `web_fetch` and `web_search` each get `"enabled": False`.

```python
tools = [{
    "type": "agent_toolset_20260401",
    "default_config": {"enabled": True, "permission_policy": {"type": "auto"}},
    "configs": [
        {"name": "web_fetch", "enabled": False},
        {"name": "web_search", "enabled": False},
    ],
}]
```

Pass that list as `tools` to `client.beta.agents.create`. Turning both web tools off is the recommended setup unless the job needs the web.